# Questions and answers: Claude Code sandbox auto-allow

*What does auto-allow do?*

It works with Bash sandboxing, the Claude Code feature in which the operating system limits the file writes and network hosts available to Claude's shell commands. When auto-allow is on, most sandboxed Bash commands are approved and no prompt appears. Claude Code can nevertheless ask about or block some of the commands that run in the sandbox.

*My commands run through the PowerShell tool. Will the prompts stop?*

Don't count on it. The sandbox does cover commands from the PowerShell and Monitor tools, but PowerShell commands and some Monitor commands are among those that Claude Code can still prompt for or block.

*Does my permission mode matter once auto-allow is on?*

Yes. In plan mode or auto mode, a sandboxed command can still be asked about or blocked. The permission mode also continues to decide what happens when a command tries to reach a host you haven't allowed, and when Claude asks to run a command unsandboxed.

*Are auto mode and auto-allow the same thing?*

They are separate. Auto mode (`auto`) is a permission mode that uses a classifier to review requests, while auto-allow concerns the approval of sandboxed commands.

*Where do I put sandbox settings so that every project gets them?*

Add them to `~/.claude/settings.json`, which applies across projects. For a single project, use `.claude/settings.local.json`, keeping in mind that Claude Code can ignore its entries, such as when managed settings set `allowManagedDomainsOnly` to `true` or `allowUnsandboxedCommands` to `false`.